**Pairing Claude Code with Claude Desktop on Bedrock, Google Cloud, Foundry or a gateway**

Organizations running Claude Code through Amazon Bedrock, Google Cloud, Microsoft Foundry or an LLM gateway gained two links to Claude Desktop on January 5, 2027, in version 2.1.359. A shared provider account between the two apps was the condition for each. First, connectors that the organization had configured in Claude Desktop became available in Claude Code. Second, and only with Claude Desktop on the same computer, users could run the `/desktop` command or `claude --desktop`.